**We're rotating the agent token signing key on our self-hosted Claude Managed Agents server. I added the new key to `published_key_files`, so the server signs with it now and our web host serves it, right?**

Neither has happened yet. `agent_identity.published_key_files` (`CMA_AGENT_IDENTITY__PUBLISHED_KEY_FILES`) holds paths to additional PEM public keys that belong in the key set. It is the setting to use during a rotation, but a key on that list isn't thereby used for signing. The signing key is the one configured through `key_file`, `key_secret`, or `kms_key`.

Publishing is a separate step too. Editing the server's list doesn't change what your web host serves. Give the list to `export-issuer`, then publish the files it produces again. Only then does the extra public key appear on your web host.